Lena, a backend developer, wants Claude to run her AWS scripts from a Slack channel. She starts drafting a plan to copy credentials into the environment where Claude runs commands, then adds a second task: pulling container images from Amazon ECR with Docker.

The first plan is unnecessary with a Claude Tag AWS role connection, in which Claude signs in to an IAM role using a short-lived identity token. Claude calls AWS with `curl`, an AWS SDK, or the AWS CLI, just as it does with an AWS SigV4 credential, the stored-key alternative. Agent Proxy signs each request at the network boundary with the role's temporary credentials, so Claude's sandbox never holds them.

Her second task hits a limit. Some tools don't work through the connection, and Docker with Amazon ECR is one of them.